The ElevenLabs <> Claude cookbook in Anthropic's claude-cookbooks repository contains two pieces. The Low Latency Voice Assistant Notebook is an interactive, step-by-step tutorial on building a voice assistant and minimizing latency through streaming. The WebSocket Streaming Script is, in the cookbook's description, a production-ready conversational voice assistant with continuous microphone input, gapless audio playback and the lowest possible latency using WebSocket streaming. The recommended sequence is to set up the environment, work through the notebook, and then run the script.